**Reaching users who work on claude.ai or in Cowork**

An author whose users are on claude.ai or in Cowork does not need a separate package for them, because the plugin folder built for Claude Code installs there as well. What changes is how much of it loads. Certain component types work only in Claude Code, so a plugin may install on claude.ai or in Cowork while part of it stays unloaded. Before relying on a given component outside Claude Code, the author should look it up in the component support table, which shows support per surface.